The Miro plugin for Claude Code includes six custom skills. They are `/miro-browse`, `/miro-diagram`, `/miro-doc`, `/miro-table`, `/miro-code-spec` and `/miro-code-review`. The first four cover exploring a board and creating diagrams, documents and tables. The last two, `/miro-code-spec` and `/miro-code-review`, are aimed at development workflows such as extracting specs and reviewing pull requests.